# How to Fetch an RBAC Group by ID with curl (Claude API, Claude Enterprise)

These steps read one RBAC (role-based access control) Group through Get RBAC Group, a beta organization endpoint of the Claude API that returns a single group when given its ID. They apply only to Claude Enterprise organizations, since the RBAC Groups API is limited to those.

**1. Put the group's ID in a shell variable.** The endpoint has one path parameter, the string `rbac_group_id`, which identifies the group to retrieve. The command below fills it from `RBAC_GROUP_ID`.

```bash
RBAC_GROUP_ID=rbac_group_012rppKaSVsmTo6NqRDXQXNF
```

That value is a sample ID, so substitute the ID of a group in your own organization.

**2. Make the API key available as `ANTHROPIC_API_KEY`.** The request sends the key as a bearer token, meaning that the `Authorization` header contains the word `Bearer` followed by the key.

**3. Run the request.**

```bash
curl https://api.anthropic.com/v1/organizations/rbac_groups/$RBAC_GROUP_ID \
    -H 'anthropic-version: 2026-10-21' \
    -H "Authorization: Bearer $ANTHROPIC_API_KEY"
```

Two headers are passed here. The `anthropic-version` header is an optional string for this endpoint, and this command sets it to `2026-10-21`. The `Authorization` header carries the credential. It is wrapped in double quotes so that the shell replaces `$ANTHROPIC_API_KEY` with the actual key.

**4. Read the reply.** A 200 response contains the group as JSON.